Prompt injection carried in untrusted content can push a perfectly honest local server to reach beyond its task, using any access you handed it. Other servers are legitimate yet collect too much on their own, taking in files, environment variables or network traffic unrelated to their purpose. For local Model Context Protocol (MCP) servers, this threat is called an overcollecting server.